**Q: Planning an agent that reads PDFs, and our only Claude access is bedrock-runtime. What's actually listed for PDFs there?**

For Amazon Bedrock (bedrock-runtime), PDF availability is listed for one API: the Messages API. It covers all Claude models and takes base64 sources only, so each PDF must be encoded into the request's `document` block instead of being referenced by `file_id`. No Managed Agents entry for PDF support appears for that platform.

Claude Models on Google Cloud (Google managed) has identical terms: Messages API only, all models, base64 only.

If your design depends on Managed Agents reading PDFs, the platforms listing that combination are the Claude API, Claude Platform on AWS, Claude Models on Google Cloud (Anthropic managed), and Amazon Bedrock, which is listed separately from bedrock-runtime and is also limited to base64.